Reviewing a pull request, Dmitri sees that a new Claude Code plugin keeps its per-project options in a plain markdown file outside the usual folder, and he wonders what it ought to be called. The plugin-settings skill in the plugin-dev plugin sets three naming rules. The file follows the `.claude/plugin-name.local.md` format, the name part matches the plugin's name exactly, and the `.local.md` suffix marks it as a user-local file. The multi-agent-swarm plugin, for instance, uses `.claude/multi-agent-swarm.local.md`.

Three things are warned against as well: placing the file in a directory other than `.claude/`, naming it inconsistently, and using a plain `.md` without `.local`. For the last one the skill gives its reason, which is that such a file might be committed.